After switching a request to the streaming helper, you may still need the headers that the Claude API sent back. In the Anthropic TypeScript SDK, `.asResponse()` can't provide them for `client.messages.stream()`, because what the helper returns isn't an `APIPromise`, the promise type on which `.asResponse()` is called. Keep the stream in a variable and call `.withResponse()` on it instead.

```typescript
const stream = client.messages.stream({
  max_tokens: 1024,
  messages: [{ role: "user", content: "Hello, Claude" }],
  model: "claude-opus-5-6"
});
await stream.withResponse(); // not stream.asResponse()
```